**`email_verified`: scope, states, and triggers**

`email_verified` needs the `email` scope in signing in with Claude, a Beta Service. It is `true` or absent and never `false`, so at sign-in an absent claim means treating the address as unverified. Three ways of signing in to Claude set it to `true`: Google, when Google reports the address as verified; the organization's single sign-on (SSO), when the address is on one of its verified domains; and an emailed link or code that Anthropic sent to the address and the person used.